**Concentration and unfunded concentration: two flags in the alts brief. What's the difference?**

They measure different things in the alts-brief skill of Anthropic's Claude for Financial Advisors plugin. The concentration flag covers any single manager, strategy or vintage year that makes up an outsized share of the household's alternative-investments book. The unfunded concentration flag identifies which fund holds the largest share of the remaining unfunded commitment, the committed amount not yet called. The skill describes that fund as the likeliest source of the next capital call and the one to watch against the household's cash.